Schema compilation is a one-time cost that the Claude API incurs when structured outputs, the feature that holds Claude's response to a JSON schema, meet a schema they have not seen before. The first request with that schema takes longer as a result. Requests that reuse the same schema afterward draw on a cache that lasts 24 hours. Claude Opus 5.6 and Claude Sonnet 5.6 are an exception to the "once" rule: they can compile the same JSON output schema again on a later request, and frequent compiling can come back as a 429 or 529 error.